**I'm new to the Compliance API and was pulling a transcript when I got "Captured content is temporarily unavailable." Has the transcript been lost?**

That message doesn't report a loss. A 503 `overloaded_error` reading "Captured content is temporarily unavailable. Try again shortly." says that the transcript content of a local session, one run on a user's machine, can't be returned at this moment. Usually the condition is transient.

Resend the request with exponential backoff and keep the same `page` cursor value, since the failed call gave you nothing to store.

One case lasts longer: an organization that uses customer-managed encryption keys gets this same message from the messages endpoint for content its key cannot decrypt, until the key is usable again.